The Anthropic organization of an event-ticketing vendor was created through Google Cloud Marketplace. The vendor now wants retained Claude prompts and responses from its venue clients stored in its own bucket, and asks whether its current accounts are enough.

The feature is Enterprise Frontier Safeguards (EFS), in beta (Preview) for Claude models on Google Cloud (Google managed), and the Marketplace organization does not qualify. A company offering EFS to its end customers needs:

- An Anthropic organization on the Claude Console, created as a company and not through Google Cloud Marketplace.
- The Organization Admin role in that organization.
- A Google Cloud project where it has the Owner role, which carries no production traffic and is only for end customers with EFS.

If the vendor uses domain-restricted sharing or VPC Service Controls, it should talk to its Anthropic account team before starting.